Promotions end, and for that reason a date-bound promotion is the alternative when an operator wants a permanent price move larger than `max_price_delta_pct` allows. The merchant agent in Anthropic's commerce-agents repository should present that option and let the operator decide, not swap it in without being asked. That limit is one of the movement caps, which sit beside the per-change item cap and protected fields (a regulated fee, for instance) in the list of guardrails given by the pricing-promotions skill.